**Decision Guide: Is This Communication an Advertisement Under Rule 206(4)-1?**

This guide follows the advertisement test in the SEC Compliance Checklist for Client-Facing Content, a July 2026 snapshot of the rules that serves the compliance skill in Anthropic's Claude for Financial Advisors plugin. Rule 206(4)-1 is the SEC Marketing Rule.

1. **Is it a compensated testimonial or endorsement?** If so, it is an advertisement, whether the compensation is cash or non-cash.
2. **Does it offer advisory services, directly or indirectly?** For prospective clients or private fund investors, the test asks about an offer of advisory services. For current clients or private fund investors, it asks about new or additional advisory services.
3. **Does that offer go to more than one person?** Then it is an advertisement.
4. **Does it include hypothetical performance?** Backtests, projections and targets are hypothetical performance. An offer containing them is an advertisement even with a single recipient, with two exceptions: a response to an unsolicited request for that hypothetical performance, and a one-on-one with a private fund investor.
5. **Does an exclusion fit?** The checklist excludes extemporaneous live oral communications, information in regulatory filings, and most one-to-one communications without hypothetical performance.

When an advertisement contains hypothetical performance, the checklist permits it only with three things in place: policies to ensure relevance to the audience's financial situation and objectives, enough information to understand the criteria and assumptions, and information on risks and limitations. It is generally prohibited for mass audiences.

A finding of "not an advertisement" does not end the review. Section 206 antifraud duties cover all of an adviser's client communications: no untrue statements, no misleading omissions, and disclosure of conflicts.